**Q: We lean on prefills (ending `messages` with our own assistant text) with Claude Opus 4.5 and Claude Sonnet 4.5 in the Messages API. Can we just stay on them, or swap in whatever replaces them?**

Both plans have a catch. On Anthropic-operated platforms, Claude Sonnet 4.5 is already retired, and all requests to a retired model fail. Claude Opus 4.5 is deprecated on those same platforms. Partner-operated platforms decide their own retirement schedules, so check the status on the platform you actually use.

Changing only the model name won't work either, because the recommended replacements for both models don't accept a prefill. Rework the requests as part of the migration: end `messages` with a `user` message, then use structured outputs for JSON that follows a schema, or describe the format you want in the `system` field.